**Q: Our styles live in Figma and our guidelines live in Notion. Do I have to export all of it before Claude Cowork can build a brand skill?**

Claude Cowork can read both tools directly. Add a connector, which is a link that lets Claude work with one of your systems, for each tool you want it to use. The Figma connector reads published variables, type styles and components straight from the library file. The Notion connector pulls the brand guidelines and the voice doc from the place where your team already maintains them. You control the permissions and access for these connectors, so Claude works within the access you grant while it builds a skill such as /on-brand.